Engineers at a logistics company keep asking their IT administrator, Helen, why they can't use the newest models that friends at other companies already have. Her company uses Claude Code on an Enterprise plan, and in version 2.1.354 Opus 5.6 and Sonnet 5.6 were off at first on Enterprise plans. An admin can turn them on. Once Helen does, `opus`, `sonnet` and saved 5.5 picks use the 5.6 models, while the default stayed on Opus 5.5 for the time being.

A second rule applies if the company runs the Claude apps gateway. The same release kept the gateway on the 5.5 models: `auto_include_builtin_models` leaves out Opus 5.6 and Sonnet 5.6, so they are refused until an admin lists them under `models`.